New hires at a logistics company keep telling the help desk the same thing: for the first few minutes after opening Claude Desktop on their Windows laptops, the company's usage note above the message box is missing. Aisha, who wrote the note as a PowerShell script, finds `was stopped after 10 seconds` when she searches `main.log` for `sessionStatusLine`.

The note is the status line in Claude Desktop on third-party (3P), and its program has 10 seconds to finish. On Windows, a `.ps1` script can be slow to start for a few minutes after a user first opens Claude Desktop, which can push it past that limit. A `.cmd` or `.exe` file starts faster, so Aisha can switch to one and set the `command` field of `sessionStatusLine` to its full path. She can also leave it: if the line appears after a later turn ends or the app regains focus, nothing needs fixing.